The technical lead of a small legal-software team is reviewing a contract search tool. Every question triggers one scoring call per contract, and all of those calls use the same model that writes the final answer.

She can divide the work the way the Claude Cookbook guide "Summarization with Claude" does. Its Python example of Summary Indexed Documents, a retrieval method that ranks documents by their summaries, uses two models. `claude-haiku-5-5` does the ranking, chosen there as a cheaper, faster model; it reads a summary and a query and returns a relevance number from 0 to 10. `claude-sonnet-5-5` has the other two jobs: writing each document's summary at ingestion and extracting the relevant clauses from the top-ranked document.

In code, the split is the `model` argument of `client.messages.create`: `model="claude-haiku-5-5"` for the repeated ranking calls, and `model="claude-sonnet-5-5"` for summaries and extraction.